**Q: We also run agents other than Claude. I believe the Zoom plugin ships something for them and is MIT licensed. Have I got both right?**

Both are right. The Zoom plugin, at `partner-built/zoom-plugin` in Anthropic's `anthropics/knowledge-work-plugins` repository, is packaged first as a Claude plugin, but it also includes an `AGENTS.md` file for agent ecosystems that use a repo-level discovery file.

According to the README's cross-platform notes, the reusable core remains the `skills/` tree and its `SKILL.md` files. That tree holds the slash workflows, the internal routing skills and the Zoom reference library. As for licensing, the README lists the Zoom plugin's license as MIT.